**One `permission_policy` is needed on Amazon Bedrock and self-hosted servers**

Setting `permission_policy` on at least one of an agent's custom tools is what makes `evaluated_permission` appear when Claude Managed Agents runs on Amazon Bedrock or on a self-hosted Claude Managed Agents server. If none of the agent's custom tools sets it there, the agent's `agent.custom_tool_use` events come without `evaluated_permission`, the field that a client checks before running a call. In a tool's definition, the setting sits beside `input_schema`:

```json
"permission_policy": { "type": "auto" }
```